**Client gives up before the paused response arrives. What timeout should I set?**

Set it to the server timeout or higher. Resumable Messages (beta, header `resumption-2026-10-08`) lets the Claude API pause a turn at `max_tokens`, at the server timeout, or with `pause_turn`, and return a resumption token for continuing it. A client that caps the duration of a whole request at a lower value can stop waiting before that response comes back. The rule covers both ways of resuming: your own loop and the SDK's automatic resuming, such as `BetaAutoResumeMiddleware` in Python. It concerns only clients that limit total request time. If a request can't run for 60 minutes in your setup, shorten the server timeout so that the turn pauses sooner.